Several working copies of the same widget can pile up in one Claude conversation, such as two or three shopping carts that all still respond to clicks. This is the default behavior for MCP Apps, the widgets rendered by MCP tools. Every call to the rendering tool gets its own iframe, and the host provides no API for removing older iframes once a newer one is mounted, so the earlier copies stay live.